**What string do I search for to find leaked environment keys in self-hosted Claude Managed Agents logs?**

Environment keys look like `sk-ant-oat01-...`, so search for that prefix. A key might be in the server log if someone gave it to the `cma-server-admin` command in place of an ID. Replace every environment key that turns up.

A clean log doesn't cover the other route. If your own workers use the `srt` sandboxing script, sandbox code could read the environment key. In that case, set up the script and its policy again from the documentation in the new release's archive, and only then replace the key. You can do both fixes before you upgrade, and an exposed key keeps working until it is replaced.